Claude's web search tool is eligible for zero data retention (ZDR), with restrictions for Covered Models, and for HIPAA readiness. The tool version affects this. `web_search_20260209` and later versions use dynamic filtering, where Claude writes and runs code to filter search results, and for that reason they are not eligible by default for Legacy ZDR, EFS ZDR or HIPAA readiness.